A systems administrator at a regional bank is mapping out a small internal tool for managing which of the company's Slack channels Claude works in, and she wants the whole set of calls in front of her before writing any code. The Claude API covers this with the Claude Tag Slack Channels endpoints, which are in beta and work at the organization level. There are five operations on two paths:

```
POST   /v1/organizations/claude_tag/slack_channels        (Set Up)
GET    /v1/organizations/claude_tag/slack_channels        (List)
GET    /v1/organizations/claude_tag/slack_channels/{id}   (Get)
POST   /v1/organizations/claude_tag/slack_channels/{id}   (Update)
DELETE /v1/organizations/claude_tag/slack_channels/{id}   (Remove)
```

Set Up and List use the collection path, while Get, Update and Remove take the channel's identifier as `{id}`. Her tool should note that Update uses POST, the same method as Set Up, so the path is what tells those two apart.